**Computer use and mouse-resistant UI elements**

Claude's computer use tool controls a desktop with both mouse and keyboard actions, and the mouse is not always the easier route. Certain UI elements, with dropdowns and scrollbars as typical cases, might be tricky for Claude to manipulate through mouse movements on supported models such as Claude Opus 5.5. When you observe that trouble, try prompting Claude to use keyboard shortcuts. In the `computer_toolset_20260801` toolset on the Claude API, shortcuts such as `"ctrl+s"` or `"alt+Tab"` are sent through the `key` member tool.